At a bicycle parts wholesaler, Dana keeps a calendar reminder to ask her agent for yesterday's order report at nine each working day. When she is away, nobody asks, and no report gets written.

A scheduled deployment in Claude Managed Agents (beta) replaces the reminder. She sends `POST /v1/deployments` on the Claude API, with the header `anthropic-beta: managed-agents-2026-04-01` and this JSON body:

```json
{
  "agent": {"id": "agent_011CZkYpogX7uDKUyvBTophP", "type": "agent"},
  "environment_id": "env_011CZkZ9X2dpNyB7HsEFoRfW",
  "initial_events": [
    {
      "type": "user.message",
      "content": [{"type": "text", "text": "Compile yesterday's orders into report.md."}]
    }
  ],
  "name": "Daily order report",
  "schedule": {
    "type": "cron",
    "expression": "0 9 * * 1-5",
    "timezone": "America/Los_Angeles"
  }
}
```

Here `agent` says who does the work, and that agent must exist and not be archived. `environment_id` picks the container configuration for sessions, `initial_events` holds the instruction, `name` labels the deployment, and `schedule` makes it recur on weekday mornings in Los Angeles time. Dana substitutes her own agent and environment IDs.